An oral historian has a drive full of interviews recorded over several years, and typing them out by hand is taking too long. A graduate student who writes code offers to help and looks for a worked example of turning existing recordings into text.

The Claude Cookbooks, Anthropic's collection of code and guides at `anthropics/claude-cookbooks` on GitHub, have one. The repository's Deepgram part, in `third_party/Deepgram`, offers the Pre-Recorded Audio Notebook, which lets developers transcribe pre-recorded audio using Deepgram. It suits the historian's case because the interviews are already recorded, and speech-to-text is one of the capabilities that Deepgram provides.

The student opens `third_party/Deepgram/README.md`, finds the entry for the Pre-Recorded Audio Notebook, and can get a free Deepgram API key from the Deepgram Console at console.deepgram.com.